Where one state's rule departs from a company-wide employment policy, the difference goes into a short separate piece headed "[State] Supplement". It tells employees working in that state what they are subject to in addition to, or instead of, the core policy, and it cites the state law if that helps. Nothing from the core is restated, because only the differences belong there. One such supplement per differing jurisdiction is Step 4 of the `policy-drafting` skill in Anthropic's employment-legal plugin, published in anthropics/claude-for-legal.